**From a user question to automatically executed tools in C#**

Asking Claude something and having its tool calls run without a handwritten loop takes four moves in the Claude C# SDK. Create the client with `new AnthropicClient()`. Put the question in `new BetaUserMessageParam { Content = "..." }` inside a `MessageCreateParams`. Pass that request, followed by a list of `BetaRunnableTool` objects, to the beta tool runner method. Read the results with `await foreach (var message in runner)`. The method is `client.Beta.Messages.ToolRunner`.

```csharp
var runner = client.Beta.Messages.ToolRunner(parameters, [getWeatherTool, calculateSumTool]);
```

Here `parameters` is the `MessageCreateParams`.